**Writing a smoke test for AKS → Claude API federation. What should it assert, and where should it run?**

Run it inside a pod labeled for Entra Workload Identity on Azure Kubernetes Service. The pod trades its Kubernetes-projected token for a Microsoft Entra access token, then exchanges that token with Anthropic at `POST /v1/oauth/token`. Assert three things about the Anthropic response: the status is `200`, `access_token` starts with `sk-ant-oat01-`, and `expires_in` is present, expressed in seconds. A rejected exchange gives your test little to report, because it is an opaque `401` `authentication_error` with the message `Authentication failed`. The deny reason is on the authentication history page in the Claude Console.